**What goes into the valuation part of a report from Anthropic's sector-overview skill?**

Valuation context is the fourth step of the sector-overview skill in the market-researcher plugin of anthropics/financial-services, and it has four components. It presents the sector's trading multiples, both current levels and the historical range. It identifies what drives a premium or a discount, with growth, margins and market position named as the drivers. It reports multiples from recent merger and acquisition (M&A) transactions. It also asks how the sector compares to the broader market. A valuation summary then appears in the final Word or PowerPoint output.